**Q: I'm fairly new to the TypeScript version of the Claude Agent SDK. I have a session ID saved and want to spin off a copy of that conversation. Which options do I set, and do I have to wait until the end to learn the copy's ID?**

What you want is a fork. Pass `resume` with your saved ID plus `forkSession: true`. There's no need to wait: the fork's ID is available as `message.session_id` on the message whose `type` is `"system"` and `subtype` is `"init"`.

```typescript
import { query } from "@anthropic-ai/claude-agent-sdk";

const sessionId = "..."; // your saved ID
let forkedId: string | undefined;

try {
  for await (const message of query({
    prompt: "Instead of JWT, outline how OAuth2 would work for the auth module",
    options: { resume: sessionId, forkSession: true, maxTurns: 5 }
  })) {
    if (message.type === "system" && message.subtype === "init") {
      forkedId = message.session_id;
    }
  }
} catch (error) {
  console.error(`Session ended with an error: ${error}`);
}
```

Keep the `try`/`catch`, since a single-shot `query()` throws after yielding an error result.